# Pre-production audit for the self-hosted Agent Proxy

Use this list before putting Claude Code's self-hosted Agent Proxy (public beta) into production. Part one looks at what sessions on your runners can reach without it. Part two looks at who could tamper with it when it runs in a Kubernetes pod.

## Around the proxy

The proxy leaves these paths open, so each needs a plan of its own:

- [ ] Direct access to the Anthropic API, wherever the runner egress rule permits it
- [ ] The runner's secret, its environment and its files
- [ ] DNS, the cloud metadata server and, in Kubernetes, a pod's own node

Lifecycle hooks run as the runner's user and need two more checks:

- [ ] List every credential that a hook passes to git and treat each as available to sessions. A session can name a credential helper or filter driver in git config, and the hook can then run it.
- [ ] Move pushes out of hooks, and stop depending on `--push-outcome-on-release` to push to your git host. Both skip the proxy, so the egress rule blocks them. Let the session push.

## Changes to a proxy pod

Confirm these before any key goes into a Secret. They apply to every workload and account other than the cluster's own controllers and administrators, and to any identity those can obtain.

- [ ] The images are pinned by digest.
- [ ] None of them can modify the proxy's workload, config, Secrets or service account.
- [ ] None of them can start a pod in the proxy's namespace or exec into one.

A pod also requires that nothing else reads the proxy's secrets. If either condition is unconfirmed, run the proxy on a VM and keep the Agent Proxy key out of the cluster.